**Q: My understanding is that the Noteplan MCP server goes beyond note content and can control NotePlan's own plugins and themes. Correct?**

Correct, and templates belong on that list too. The Claude marketplace listing for Noteplan, an MCP server for interacting with the NotePlan app on macOS, includes the line "Control plugins, themes, and templates." The plugins meant here are NotePlan's own, which are distinct from Noteplan's status as a plugin in the Claude marketplace. Two of the server's twelve tools carry matching names, `noteplan_plugins` and `noteplan_themes`. No tool in the list has "templates" in its name, although the listing does claim control of templates.